The Usage and Cost API, released on August 18, 2025, is a Claude Platform API for administrators. It lets them monitor their organization's usage data and cost data programmatically. A second administrative addition shipped on that date as well: Anthropic added an endpoint to the Admin API for retrieving information about the organization.